Terraform state, for configurations that use the Anthropic Terraform provider (in beta), is the record in which Terraform keeps what you configure, and it keeps those values in plain text. Plan output displays the same values. That includes plan output posted as a pull-request comment or written to a CI log, so anyone who can read those places can read the configured values. Write-only arguments, such as the secrets of a vault credential, are left out of both state and plans.